# Self-test: Claude Enterprise MCP tunnel readiness

**1.** An organization is on the Enterprise plan, has an Owner, and is located in a supported region. Can it create an MCP tunnel today?

**2.** An internal MCP server uses the Streamable HTTP transport and accepts calls without OAuth. Can it be added as a connector through the tunnel?

**3.** An engineer opens an existing tunnel's page in claude.ai. There is no **Beta** badge, but the **Connect tokens** section is missing. What comes before the Docker Compose setup?

**4.** A deployment can hold the certificate authority (CA) key, can have a setup token, and can reach `api.anthropic.com`. Who creates the server certificate for `mcp-proxy`, the stack's proxy?

**5.** How does the answer to question 4 change when the CA key must stay out of the deployment?

## Answers

**1.** Only if it also has access to MCP tunnels, which is requested from the Anthropic account team.

**2.** No. The server has to require OAuth, in addition to using Streamable HTTP and fitting the limits for MCP servers.

**3.** Reading "Upgrading from research preview". Any one of three signs marks a research preview tunnel: a **Beta** badge, a **Beta token**, or an absent **Connect tokens** section.

**4.** The stack's setup component. Neither your own server certificate nor your own CA is called for, so the setup token option applies. The component creates the CA and the certificate, and adds the CA through the tunnel certificate API, which is in beta, using an Owner's setup token. The CA key ends up in the deployment.

**5.** You supply your own server certificate, which means creating a dedicated CA and handling issuance and renewal yourself.